# How to get text from a Claude Code hook to Claude

Whether Claude reads a hook's output depends on the event, the stream and the exit code.

**1. To add context, print plain text and exit 0.** This works on `UserPromptSubmit`, `UserPromptExpansion`, `SessionStart` and `PostModelSwitch`, where Claude can see the text and act on it.

```bash
#!/bin/bash
# SessionStart hook
echo "Run npm test before committing."
exit 0
```

On `PreCompact`, stdout has a different destination: it becomes instructions for the compaction summary.

**2. Make sure that the output counts as plain text.** Claude Code doesn't add stdout that it failed to parse. For non-async hooks, output is plain text when `{` and `}` don't wrap it, so a JSON array or a quoted JSON string qualifies. One JSON object with only whitespace around it, on any number of lines, is JSON output instead. A block between braces that isn't valid JSON is a parse failure.

**3. Check line-by-line JSON.** Suppose that two or more lines each parse as JSON, with the first starting with `{` and the last ending with `}`. They pass as plain text as long as none is a JSON output object setting a field. One such line makes the whole output a parse failure, so that object must be printed on its own.

**4. To warn Claude after a tool ran, use stderr and exit 2.** In a `PostToolUse` or `PostToolUseFailure` hook, Claude then sees the stderr, although the tool has already run. With exit 0, stderr never reaches Claude. You can read it yourself on events such as `PreToolUse` by enabling debug logging.